About a third off the cost at a similar score: that was the result on Anthropic's internal defect-search benchmark when parts went to Claude Sonnet 5.5 subagents under Claude Opus 5.5, compared with a separate Opus 5.5 session at default effort for each part. Putting Claude Fable 5.2 in the lead role instead added 19% to the cost and left the score roughly unchanged. This orchestrator approach follows the rule for anything larger than one context window: divide it, and assign one session or one subagent to each part.